**Which read scopes does Claude's Microsoft 365 connector request for calendars, Teams and the directory?**

For work and school accounts in a Microsoft Entra tenant, the connector requests these delegated permissions, which Claude uses on behalf of each individual user:

- **Calendar:** `Calendars.Read` for events and `Calendars.Read.Shared` for calendars shared with the user.
- **Teams chats:** `Chat.Read` and `ChatMessage.Read` for messages, `Chat.ReadBasic` for metadata, and `ChatMember.Read` for information about participants.
- **Teams channels:** `Team.ReadBasic.All` for team names and descriptions, `Channel.ReadBasic.All` for channel names and descriptions, and `ChannelMessage.Read.All` for channel messages.
- **User directory:** `User.ReadBasic.All` for basic profile information on all users in the organization, and `People.Read` for finding people, for example to start a chat with them.